**Q: My team built a custom connector and a desktop extension for Claude, but neither shows up at claude.ai/directory/manage. Is the dashboard broken?**

Nothing is broken, because neither of those belongs there. The submissions dashboard in the Claude developer portal covers remote MCP servers that are listed in the Claude directory. Custom connectors are not included, and neither are local servers packaged as desktop extensions. The view is also limited to your own organization: you see what your organization submitted, and you can't look at submissions from anyone else. If your organization submits a remote MCP server to the directory, that submission is what will appear on the dashboard.